**Recognizing Claude without a table of registered apps**

Dev is a solo developer adding sign-in to his recipe-planning connector. He has sketched a database table of approved client apps and a signup endpoint, and he would rather not maintain either just so his consent screen knows that Claude is asking.

A Client ID Metadata Document (CIMD), defined in draft-ietf-oauth-client-id-metadata-document, removes that work. Under CIMD, the `client_id` that Claude sends is an HTTPS URL. Dev's authorization server fetches that URL while handling `/authorize` and reads Claude's registration details from the document it finds.

As a result, Dev doesn't register Claude ahead of time, doesn't keep a client database, and doesn't run a Dynamic Client Registration (DCR) endpoint. Claude normally chooses CIMD only when his authorization server metadata advertises both `client_id_metadata_document_supported: true` and `"none"` in `token_endpoint_auth_methods_supported`.